**Q: Can I add the computer-use-best-practices quickstart from anthropics/claude-quickstarts as a dependency and import it into my app like an SDK?**

That isn't what it is built for. The computer-use-best-practices quickstart, titled "Computer and Browser Use with Claude," lives in Anthropic's GitHub repository anthropics/claude-quickstarts, and its README opens with a caution that it is "a reference implementation for instructional purposes only." The project is meant to be read, understood and modified for your own use case. It is not meant to be imported as a library or treated as a production-ready SDK. The intended approach is to study how the code works and then adapt it to what you are building.